**How to Run the O6 Alignment Check in `k12-lesson-differentiation`**

The `k12-lesson-differentiation` skill, from Anthropic's k12-teacher-skills repository, produces a teacher plan and three tier documents for students. It instructs Claude to run all of its cross-checks first and to make no document until every item passes. Check O6, artifact alignment, compares the plan and the tier documents in both directions.

1. **Read from the plan outward.** List each task the plan assigns: tier problems, the exit ticket, the anchor activity and early-finisher work. Every one needs a printed student-facing block on at least one tier document, and a task that is only described in the plan fails. The anchor activity must print on all three, through:

   ```
   from_shared: anchor_activity
   ```

2. **Read from each tier document back.** List everything printed: problems, the extension with its sub-parts, items found on one tier only, the exit ticket, "If you finish early" and "Reflect." Each belongs in that tier's Worksheet tasks line in the plan, with its scaffold named. A printed task missing from the plan fails, and so does a scaffold, task or organizer that the plan names but no worksheet prints.

3. **Aim at the right material.** Because `from_shared` blocks guarantee shared content, concentrate on document-specific blocks and the plan's prose.

4. **Confirm the standard.** The exact `shared.standard_code` string must appear in the `eyebrow` of each tier document, in the form `"[Grade] [Subject] · [standard_code]"`.

5. **Fix mismatches** before making the documents.

A separate classroom-ready rule covers materials. When a task depends on a visual, the visual prints on the worksheet that uses it, or the task is rewritten to work from what does print. Any other named resource must be printed in the package, be equipment the classroom has, or come with a stated access path; anything harder to get stays out unless the teacher steered toward it.